To start encrypting certain new Claude data at rest with its own cloud-held key, an eligible Claude Enterprise organization begins with a request for access to its Anthropic account team. Connecting the key comes later, once Anthropic has enabled the feature, and that task falls to the organization's Owner or Primary Owner. This request, enablement, and connection sequence is how an organization obtains customer-managed encryption keys (CMEK).